A law student practicing for a cold-call, where a professor questions a student about an assigned case in class, gets the predicted questions one at a time. Claude asks the first, waits for the reply, and advances only after acknowledging a response that is correct and soundly reasoned. This ask-and-wait method is the `socratic-drill` pattern, which Step 3 of `/law-student:cold-call-prep` tells Claude to use. That skill belongs to the Law Student plugin in Anthropic's claude-for-legal repository.